**Comparison: exact tests, reasonableness tests and user review in the lbo-model skill**

The checks that the lbo-model skill lays down for Claude can be sorted into three kinds. The skill ships in the model-builder plugin of Anthropic's financial-services GitHub repository and completes Leveraged Buyout (LBO) templates in Excel.

**Exact tests** have a yes-or-no answer. The sensitivity table is one example. Its grid must be odd-sized, 5×5 or 7×7, with axes symmetric around the base case in the pattern `[base-2Δ, base-Δ, base, base+Δ, base+2Δ]`. The true center cell, marked with bold font and the medium-blue fill `#BDD7EE`, must equal the model's actual IRR (internal rate of return) or MOIC (total proceeds divided by total investment), which confirms that the table is wired correctly. Cell construction is another example. A calculated value typed in as a number stops the model updating when inputs change, so calculations must be formulas referencing other cells. Copied formulas that point to the wrong place are repaired by verifying all links and using suitable $ anchoring.

**Reasonableness tests** call for judgment, and they end the checklist. Magnitudes should be plausible, trends should make sense, nothing should be obviously wrong (impossible percentages, negatives where positives belong), and key outputs should sit within reasonable ranges for the analysis.

**User review** happens during the build, with a stop after each major section:

| Section | Shown or confirmed |
|---|---|
| Sources & Uses | Balanced table, plug (balancing figure) |
| Operating Model / Projections | Projected P&L, growth rates, margins |
| Debt Schedule | Beginning/ending balances, interest, waterfall logic |
| Returns | Cash flow series, IRR/MOIC signs and ranges |
| Sensitivity Tables | Each cell varies, base case where expected |

After each of the first four sections, Claude is to get the user's sign-off before building the next one.